To let Claude Tag use repositories from your own GitHub Enterprise host in channels, first register the host, then grant its repositories in a bundle, whose grants take effect in any channel where that bundle applies. With the host registered, open the dialog for adding a repository to the bundle and choose your host from the picker labeled **GitHub instance**.